**Failed hooks in Claude Code mods**

A failed hook is a Claude Code mod hook that throws, times out, or returns a result of the wrong shape. Such a failure doesn't break the session. When the hook has no `.catch` error handler, the outcome turns on `next`, the function that passes the event to the next handler. Failing before calling `next` makes Claude Code skip the hook and run the next handler in its place. Failing after `next` resolved leaves that result standing, and nothing is run a second time.